**I figured Claude Fable 5.2 would have the most recent knowledge in the lineup, since it's the priciest. True?**

Not quite. Claude Fable 5.2 has a reliable knowledge cutoff of June 2026, and its training data cutoff is June 2026 as well. "Reliable knowledge cutoff" means the date through which a model's knowledge is at its most extensive and reliable.

Two less expensive models reach further: Claude Opus 5.6 and Claude Sonnet 5.6 both have a reliable knowledge cutoff of October 2026, four months later. Claude Haiku 5.5 matches Claude Fable 5.2 at June 2026. Among these four models, then, Opus 5.6 and Sonnet 5.6 have the latest reliable cutoff.